**I'm getting a 404 when I POST a new channel to `/v1/organizations/claude_tag/slack_channels`. The URL is right, so what isn't found?**

The likely cause is the channel itself. Before the Claude API's beta Set Up Slack Channel endpoint sets a channel up for Claude Tag, Claude's Slack app confirms three things with Slack: the channel is in the workspace you named, it is not archived, and it is visible to the app. A channel that fails this confirmation returns 404. Check that `channel_id` really belongs to the workspace given in `workspace_id`, that nobody has archived the channel, and that Claude's Slack app can see it.